Vision on Claude Models on Google Cloud (Google managed) lets developers send images to any Claude model through the Messages API. Two notes qualify that availability. Only base64 image sources work, so each picture travels encoded inside the request body and not as a URL or a Files API `file_id`. In addition, the request size limit is lower than the one on the Claude API.